A school district's media specialist wants one set of morning announcements grouped together and shown only in certain Zoom Rooms. She needs to control both what the group contains and where it appears.

The Zoom Rooms Content API handles this with Digital Signage library playlists. The Rooms reference in the Zoom plugin for Claude (`anthropics/knowledge-work-plugins`) lists the paths, relative to `https://api.zoom.us/v2`:

```
GET, POST          /rooms/content/digital_signage/playlists
GET, PATCH, DELETE /rooms/content/digital_signage/playlists/{playlistId}
GET, PUT           /rooms/content/digital_signage/playlists/{playlistId}/contents
GET, PUT           /rooms/content/digital_signage/playlists/{playlistId}/rooms
```

The district's developer adds a playlist with `POST` and can list all playlists with `GET`. The playlist itself is read, updated or deleted by `{playlistId}`. Its content items are read with `GET` and updated with `PUT` on `/contents`. The rooms it is published to are listed with `GET` and updated with `PUT` on `/rooms`. He verifies scopes on the Zoom API Hub.